# How to Start the Zoom Meeting SDK for Windows in Custom UI Mode

Custom UI mode lets an application replace the default meeting UI of the Zoom Meeting SDK for Windows with its own window. The SDK still renders the video, using Direct3D, but layout, window management and UI elements belong to the app. These steps follow the Custom UI architecture guidance in the partner-built Zoom plugin for Claude.

**Step 1: Set the flag before initialization.** Assign `ENABLE_CUSTOMIZED_UI_FLAG` on the `InitParam`, then call `InitSDK`:

```cpp
InitParam initParam;
initParam.strWebDomain = L"https://zoom.us";
initParam.emLanguageID = LANGUAGE_English;

// CRITICAL: Enable Custom UI mode
initParam.obConfigOpts.optionalFeatures = ENABLE_CUSTOMIZED_UI_FLAG;

SDKError err = InitSDK(initParam);
```

Leaving the flag out makes the SDK open its own default meeting window. Setting it means the SDK creates no UI, so the app has to provide everything.

**Step 2: Pick a rendering backend if auto is not wanted.** The field `InitParam.renderOpts.videoRenderMode` takes a `ZoomSDKVideoRenderMode` value. The default is `ZoomSDKVideoRenderMode_None` (value 0, auto). The other choices are `ZoomSDKVideoRenderMode_Auto`, `ZoomSDKVideoRenderMode_D3D11EnableFLIP` (D3D11 with the DXGI flip model, marked best), `ZoomSDKVideoRenderMode_D3D11` (standard), `ZoomSDKVideoRenderMode_D3D9` (fallback) and `ZoomSDKVideoRenderMode_GDI` (a software fallback for VMs).

**Step 3: Check the license.** The custom UI manager interface, `ICustomizedUIMgr`, has a `HasLicense()` method. The official SDK demo treats it as a hard gate:

```cpp
SDKError err = m_pCustomUIMgr->HasLicense();
if (err != SDKERR_SUCCESS) {
    // Demo aborts here
}
```

The Zoom plugin's guidance is softer. It says modern SDK licenses may include Custom UI by default, so logging a warning and carrying on after a failed check is safe. If the license really is missing, the SDK returns errors on the actual API calls.